"Apply broke, please help" is the entire draft of a bug report from a developer at a car-wash franchise, whose Terraform run for a loyalty-program agent stopped on an error from Claude Platform. Everything needed for a better report is already in his terminal.

When the API returns an error, the Anthropic Terraform provider, which is in beta, reports four details:

1. the error's message
2. its type
3. the endpoint
4. the request ID

Problems are reported as issues in the provider's GitHub repository, `anthropics/terraform-provider-anthropic`, at https://github.com/anthropics/terraform-provider-anthropic/issues, and the report should include the request ID. The developer copies that ID from the output into the issue. Before pasting any plan output beside it, he remembers that plans show configured values, such as the agent's system prompt, unless they are marked as sensitive or are write-only.